# Retrospective: Four Errors in Our First Validation Attempt

We discarded our first attempt to validate a preserved-thinking fix for a Claude API coding assistant on Claude Fable 5.1. With preserved thinking, editing anything already sent invalidates the `thinking` blocks that follow. Our harness stripped a per-turn reminder from earlier messages, which counts as such an edit. We ran the three-arm eval experiment: Arm 1 is today's harness, Arm 2 is that harness with `drop_block`, and Arm 3 is the fixed harness with `drop_block`. The `drop_block` setting loses invalidated reasoning where `error` would fail the request.

**1. The inputs moved.** Someone added test conversations between Arm 2 and Arm 3. Every arm has to run on one frozen input set, so the scores could not be compared.

**2. The setting went into the wrong place.** We added `drop_block` to the shipping request code. For this experiment it belongs in the eval runner's configuration and never in production code.

**3. We counted the wrong entries.** Arm 3 was marked as failing because `input_transformations`, the per-response record of dropped blocks, was not empty. The remaining entries came from the model check, a separate test of whether the current model can read a block at all. Those entries get their own tally. The pass condition has two parts: no `prefix_binding_mismatch` entries on the test slice, and an Arm 3 score within noise of Arm 1.

**4. We reported one blended row.** Results should be split by traffic class. Each class shows the three scores, the token usage, and the drop counts from Arm 2 and Arm 3 next to one another.

A zero only means something if the slice replays thinking, so the rerun also confirms that first.